**Q: I remember skill versions being long timestamps like 1759178010641129. Is that still what goes in the URL when deleting a version with the Claude API?**

Only in one case. For the Claude API's Delete Skill Version endpoint, `DELETE /v1/skills/{skill_id}/versions/{version}`, the `version` path parameter is a string holding the skill version's version ID. The exception is a request that carries the `skills-2025-10-02` beta header: such requests address versions by their Unix epoch timestamp instead, with a value such as "1759178010641129". So the right value depends on your headers. If you send the `skills-2025-10-02` beta header, use the timestamp. If you don't send it, use the version ID.